**Q: I'd like `web_fetch` in Claude Managed Agents to allow `example.com` but block `ads.example.com`. Do I just set an allow list and a block list together?**

Not on the same entry. `allowed_domains` and `blocked_domains` are mutually exclusive within one `configs` entry of `agent_toolset_20260401`. The first names the only hosts the tool can reach, and the second names hosts it cannot reach. A listed domain also covers its subdomains, so allowing `example.com` includes `ads.example.com`. Either allow the specific subdomains you want, such as `docs.example.com`, or block `ads.example.com` alone. Each tool carries its own list, which means `web_search` can use an allow list while `web_fetch` uses a block list, and a list set on one tool does nothing for the other.